Epiq Access is a plugin listed on the Claude marketplace at claude.com, under the address https://claude.com/marketplace/plugins/epiq-access. Its listing describes it in one line: "Secure, identity-aware access to the Epiq Access platform." The plugin shares its name with the platform that it connects to. The marketplace page carries an "Add to Claude" link, a set of example questions and a list of tools.